To be safe, the author of a Ruby wine-list writer for sommeliers handed the Claude client both secrets she had. Earlier versions of the Anthropic Ruby SDK sent the key and ignored the token. After she upgrades to the release for API version `2026-10-21`, the same line raises an `ArgumentError`: "Pass at most one of `api_key:`, `auth_token:`, `credentials:`, or `config:`. Received `api_key:`, `auth_token:`."

```ruby
# Raises ArgumentError
Anthropic::Client.new(api_key: api_key, auth_token: auth_token)

# Pass the one to send
Anthropic::Client.new(api_key: api_key)
```

Any two or more of those four arguments now trigger the error, whereas earlier versions raised only for `credentials:` together with `config:`. A `nil` argument counts as not passed, so an unused one may stay if its value is `nil`. The platform clients keep their own rules.